A solo practitioner has several services connected to Claude and is tired of approval prompts, so she considers letting everything run without asking. One of her connections is the CoCounsel Legal connector from Thomson Reuters, and its Usage Terms, found on its listing page, address this choice.

Users are responsible for configuring their connected environment so that Thomson Reuters content is not routed or exposed to any prohibited tool. Such tools include another Professional AI Tool, meaning a third-party application or service whose primary purpose is legal, audit, tax, compliance, or accounting work using artificial intelligence. The responsibility includes "not relying on any 'always allow' or 'auto-approve' setting that would permit it." The practitioner therefore has to review her connections and avoid either setting wherever it would let Thomson Reuters content reach such a tool.